`GET /v1/compliance/apps/artifacts/{artifact_version_id}/content` is the Claude Compliance API call for downloading the Artifacts that appear in a chat message's `artifacts` field. Those Artifacts are a separate resource from the ones listed by List Code Artifacts (`GET /v1/compliance/apps/code/artifacts`), and that listing does not return them. The download path has no `code` segment and takes an `artifact_version_id`.

```
GET /v1/compliance/apps/artifacts/{artifact_version_id}/content
```